**Q: Bit puzzled here. In a raw Claude stream, the search results block opened and closed right away with nothing in between. Did I lose events?**

Nothing went missing. That matches Anthropic's Messages API example of Claude Opus 5.6 using web search, where the two search blocks deliver data in different ways.

The `server_tool_use` block, which is the search call, streams its input through a series of `content_block_delta` events. The `web_search_tool_result` block has no deltas. Its `content` array of results is already inside `content_block_start`, and the very next event closes it:

```sse
event: content_block_stop
data: {"type":"content_block_stop","index":2}
```

Read the results from the `content_block` object of the start event, and accumulate deltas for the call's input.